# Worked example: choosing a minimum Anthropic C# SDK version for a Messages app

A developer maintains a C# assistant built on the Messages API, pinned to version 12.47.0 of the Anthropic C# SDK. Her plan has four requirements, and she looks up the release behind each.

**Requirement 1: use `claude-sonnet-5-5` and `claude-haiku-5-5`.** The Sonnet ID was added in 12.51.0 (2026-09-28) and the Haiku ID in 12.54.0 (2026-10-07). The earlier `claude-opus-5-5` ID, from 12.50.0 (2026-09-22), comes along with either release. The running minimum is 12.54.0.

**Requirement 2: use compaction.** Version 12.48.0 (2026-09-15) added the `compaction` parameter and signed compaction blocks, both in beta. Her app uses the SDK's tool runner, which gained `CompactBeforeNextTurn()` in 12.49.0 (2026-09-18). Both releases are older than 12.54.0, so the minimum holds. She records that the parameter and the signed blocks were introduced as beta features.

**Requirement 3: read cache diagnostics.** These became generally available in 12.51.0, exposed as `diagnostics` on both `MessageCreateParams` and `Message`. The minimum is unchanged.

**Requirement 4: set `speed`.** The `speed` parameter and the `usage.speed` field were added to Messages in 12.58.0 (2026-10-15). This is the newest release on her list.

**Result.** She needs version 12.58.0 or later. If she postponed the `speed` work, 12.54.0 would be enough. If she also dropped `claude-haiku-5-5`, version 12.51.0 would cover the rest.